**Write paths under the `custom-connector` skill**

The `custom-connector` skill in Anthropic's Claude for Manufacturing plugin states that "A write path is never assumed, only granted." A connector it produces is read-only by default. When a write is wanted, Claude proposes it and names its scope, and the write proceeds only on explicit approval. Step 8, "Gate every write path," makes clear that this is the same draft-and-approve rule used across the rest of the plugin, and that a connector gets no exception for being infrastructure rather than a skill output.